**Q: What happens between someone clicking something in Zoom chat and my bot answering?**

The Zoom Team Chat skill (`build-zoom-team-chat-app`), in the partner-built Zoom plugin for Claude, describes the chatbot lifecycle in four stages:

```
User Action → Webhook → Process → Response
```

A user acts, a webhook carries the event to your handler, your code processes it, and the bot responds. The skill's button-click handler shows the last stages: it receives the event, checks the button's value and replies.

```javascript
case 'interactive_message_actions': {
  const { actionItem, toJid, accountId } = payload;

  if (actionItem.value === 'approve') {
    await sendChatbotMessage(toJid, accountId, {
      body: [{ type: 'message', text: '✅ Approved!' }]
    });
  }
}
```